When a workspace should no longer be tied to a federation rule, the Claude API handles it with `DELETE` on `/v1/organizations/federation_rules/{federation_rule_id}/workspaces/{workspace_id}`. Two path values are needed, `{federation_rule_id}` and `{workspace_id}`. The credential must be an `org:admin`-scoped OAuth access token rather than an Admin API key, which is not accepted. This beta operation goes by the name Remove Federation Rule Workspace.